Browsing and organizing the background images that Zoom Rooms keeps in its library is done through the Zoom Rooms Content API. A caller can list the library's contents or its default contents, get or delete one item, and list, add, get, update or delete folders. In the partner-built Zoom plugin's Rooms reference in anthropics/knowledge-work-plugins, these calls share the prefix `/rooms/content/background` on `https://api.zoom.us/v2`.

```
GET    /rooms/content/background/contents
GET    /rooms/content/background/defaults
GET    /rooms/content/background/contents/{contentId}
DELETE /rooms/content/background/contents/{contentId}
GET    /rooms/content/background/folders
POST   /rooms/content/background/folders
GET    /rooms/content/background/folders/{folderId}
PATCH  /rooms/content/background/folders/{folderId}
DELETE /rooms/content/background/folders/{folderId}
```